**Why a new session message may leave a project's update time unchanged**

A message sent in one of a project's remote sessions doesn't change the last-update time that the Claude Compliance API reports for that project. For projects with `is_coordinated` set to true, whose conversations are remote sessions, only a change to the project's own record moves the timestamp. The "Get project details" endpoint (`GET /v1/compliance/apps/projects/{project_id}`) returns this date-time value as `updated_at`, alongside the project's creation time in `created_at`.